Standing rules kept in force when a deadline presses, a single small check prepared for each known threat, and plain means that a user can inspect and reverse rather than a black box: these three items appear together in one Claude marketplace listing. They describe part of the plain-verdict review offered by "What If the Detective Built This," a plugin credited to Lex on claude.com.